An engineer maintains a tool that scores job applicants against a fixed checklist. Each time the recruiting team changes its mind about what matters, he rewrites the checklist, and he wonders whether a different design exists.

Metaview, a company that says it helps recruiters sift through thousands of resumes a day, described one in its Code with Claude session on self-improving prompts for application review. By Metaview's account, his situation is the common one: "Most evaluation systems set the criteria upfront and rebuild every time preferences change." An evaluation system here is whatever judges applications against criteria.

Metaview said it took another route and built a system that learns from every decision recruiters make and evolves with them. The difference lies in the input: recruiters' own decisions shape the system as they are made, in place of criteria fixed at the start and later rebuilt.